Oluwaseun, a video pipeline engineer, works through a `claude remote-control` session. One of his MCP servers, a tool server connected over the Model Context Protocol, handles slow rendering jobs. His workaround has been to come back every so often and ask Claude whether the job is done yet.

Claude Code 2.1.361 (January 6, 2027) added background MCP tasks to `claude remote-control` sessions. With them, Claude is told when an MCP server's task finishes, so the news of completion reaches Claude without Oluwaseun having to prompt a check. The session type is the one started with:

```
claude remote-control
```

To confirm that his installation includes the addition, he runs `claude --version` and compares the result with 2.1.361.